An indie musician's release agent submits cover art to blogs and playlist sites. Its first attachment handler opens whatever location Claude names.

That handler is unsafe for `file_upload`, the optional member of the browser use tool (`browser_toolset_20260801` on the Messages API). The model, `claude-opus-5-6` here, writes those paths while reading untrusted pages. Unrestricted, a malicious page could direct the upload of any file the executor (the app's browser code) can read to a site the page controls.

The member is off by default. Enable it only when the executor resolves each path, following symlinks and `..` segments, and accepts nothing outside a dedicated, allowlisted upload directory holding only files meant for the task. A Python check:

```python
from pathlib import Path

UPLOAD_DIR = Path("/home/user/uploads").resolve()

def checked(path: str) -> Path:
    resolved = Path(path).resolve()
    if not resolved.is_relative_to(UPLOAD_DIR):
        raise ValueError("outside the upload directory")
    return resolved
```

The browser's download directory must not serve as that folder.